`BASH_TIMEOUT_SECONDS` and `TOOL_RESULT_MAX_CHARS` bound the local bash handler in Anthropic's Python orchestration mode example for the Claude API, a multiagent loop on `claude-opus-5-6`. The first limits each command to 60 seconds. The second cuts the combined stdout and stderr at 8000 characters, with a note appended, so that a runaway command can't flood the context window.

```python
BASH_TIMEOUT_SECONDS = 60
TOOL_RESULT_MAX_CHARS = 8000
```

```python
output = (proc.stdout + proc.stderr).strip() or "(no output)"
if len(output) > TOOL_RESULT_MAX_CHARS:
    output = (
        output[:TOOL_RESULT_MAX_CHARS]
        + f"\n(truncated at {TOOL_RESULT_MAX_CHARS} chars)"
    )
```